`computer_20251124` and `computer_20250124`, the computer use tool versions that preceded Claude's toolset, add their overhead in two pieces. The system prompt grows by 466–499 tokens, and each tool definition costs about 735 input tokens, a figure measured with `computer_20250124`. Neither number applies to `computer_toolset_20260801`, which instead adds about 4,500 input tokens with its default members, covering its member definitions and the tool use system prompt together.